**Checklist: moving a streaming Ruby call onto a Claude API beta**

This checklist is for an application that already streams from the Claude API with the Anthropic Ruby SDK and now needs a beta feature.

**1. Confirm the starting point.** Working streaming code creates a stream, prints text as it arrives, and then reads the final message for its usage:

```ruby
stream = client.messages.stream(
  model: :"claude-opus-5-6",
  max_tokens: 64000,
  messages: [{ role: "user", content: "Describe a lighthouse at dawn" }]
)

stream.text.each { |text| print(text) }

message = stream.accumulated_message
puts message.usage.output_tokens
```

**2. Change the method.** Replace `client.messages.stream` with `client.beta.messages.stream`.

**3. List the betas.** Add the `betas:` argument, which takes an array. Here `beta_names` is that array:

```ruby
stream = client.beta.messages.stream(
  model: :"claude-opus-5-6",
  max_tokens: 64000,
  messages: [{ role: "user", content: "Describe a lighthouse at dawn" }],
  betas: beta_names
)
```

**4. Leave the reading code alone.** The beta method comes with the same helpers as the standard one, so the `text` loop and the `accumulated_message` call need no edits.

**5. Preserve the sequence.** The `stream.text` loop stays ahead of `stream.accumulated_message`. A stream that has been consumed gives `stream.text` nothing to yield.

**6. Search for the flag form.** While editing, look for any `client.messages.create(..., stream: true)` in the codebase. The Ruby SDK answers that call by raising `ArgumentError` instead of streaming. Each one should become `client.messages.stream`, or the beta method from step 2 where beta features are involved.